**Q: I assumed custom roles only get assigned to individual people, so I've been treating `principal_id` as a user ID in role assignment events. Is that safe?**

No, a principal isn't necessarily a person's account. The `rbac_role_assigned` activity in the Claude Compliance API feed, `GET /v1/compliance/activities`, records an admin assigning an RBAC (role-based access control) custom role to a principal, meaning whoever or whatever receives the role. The string field `principal_type` tells you the kind: account, group, or service_account. Read it before you interpret `principal_id`, which is the principal's tagged ID and may point to a group or a service account. The role that was handed out is identified by `role_id`.